Take a Security posture attestation of `control_failed` that ends automatically and is then saved by a person with that same value. The Activity Feed of Anthropic's Compliance API first shows `lapsed`, with `control_failed` in both `status` and `previous_status`; `completed` or `accepted_risk` could equally be the value that ends. The later save has matching values in those two fields as well. Although it follows an ending, it is not labeled `attested`, and its `action` is `renewed`.